**Q: Any numbers on whether Claude's context editing and memory tool improve agent results?**

Anthropic reported two figures on September 29, 2025, from an internal evaluation set for agentic search that tested complex, multi-step tasks. Combining the memory tool with context editing improved performance by 39% over baseline. Context editing alone delivered a 29% improvement.

Both features belong to the Claude Developer Platform. Context editing automatically clears stale tool calls and results from the context window near token limits, and the memory tool lets Claude store and consult information in files outside the window. The results come from Anthropic's own internal testing and describe agentic search tasks.